# Worked example: a Bedrock agent that reads files and fetches one documentation site

Suppose an agent should search and read files, and should fetch web pages from a single documentation host. With the Anthropic Terraform provider (public beta), the `anthropic_beta_bedrock_agent` resource expresses this through `configs`, the list of per-tool overrides inside the `agent_toolset_20260401` toolset.

```terraform
resource "anthropic_beta_bedrock_agent" "example_beta_bedrock_agent" {
  execution_identity = {
    aws_role = { role_arn = "arn:aws:iam::111122223333:role/ExampleAgentRole" }
  }
  model = { id = "us.anthropic.claude-sonnet-5-5" }
  name  = "My First Agent"
  tools = [{
    agent_toolset_20260401 = {
      configs = [
        { grep = { enabled = true, permission_policy = { always_allow = {} } } },
        { read = { enabled = true, permission_policy = { always_allow = {} } } },
        { web_fetch = {
          allowed_domains    = ["docs.example.com"]
          max_content_tokens = 10000
        } },
      ]
    }
  }]
}
```

The `grep` and `read` lines use everything those entries offer, since each has just two optional attributes, the Boolean `enabled` and `permission_policy`. The braces after `always_allow` are empty because that attribute defines no fields. The same holds for `always_ask` and `auto`, and for the `glob` tool's policy.

In the `web_fetch` entry, `allowed_domains` confines the tool to URLs whose host is "docs.example.com" or one of its subdomains. Having set it, this entry cannot also carry `blocked_domains`. The hostname appears with no scheme, port or path, as every entry in either list must. The list could grow to 64 entries. To drop the restriction later, delete the attribute, because an empty list is rejected.

`max_content_tokens` caps how many tokens of fetched text go into context on each call. The value 10000 is only an illustration. Binary content such as a PDF falls outside this cap.